A code reviewer keeps receiving pull requests and reports produced by Claude, and he keeps messaging colleagues to ask which run made them and what the prompt was. One teammate has begun pasting screenshots into PR descriptions.

A link does the job better. Every Claude Code cloud session has a transcript URL on claude.ai, and the session can read its own ID from the `CLAUDE_CODE_REMOTE_SESSION_ID` environment variable. With it, Claude can put a traceable link in PR bodies, commit messages, Slack posts, or generated reports, so the reviewer can open the run that produced them. This command prints the link, swapping the ID's `cse_` prefix for `session_`:

```bash
echo "https://claude.ai/code/${CLAUDE_CODE_REMOTE_SESSION_ID/#cse_/session_}"
```

Cloud sessions are available on Pro, Max, Ultra, and Team plans, and to Enterprise users whose seat includes Claude Code.